**Design note: planning resources for a Claude Managed Agents session**

Consider an agent that compares a batch of CSV files against code in two repositories and remembers findings between runs. Managed Agents (beta `managed-agents-2026-04-01`) covers all three inputs with session resources, the term for files, GitHub repositories and memory stores attached to a session.

*Files.* Each CSV is uploaded through the Files API and then referenced by `file_id`. In TypeScript:

```ts
const file = await client.beta.files.upload({
  file: fs.createReadStream("data.csv"),
});

const session = await client.beta.sessions.create({
  agent: agent.id,
  environment_id: envId,
  resources: [
    { type: "file", file_id: file.id, mount_path: "/data.csv" }
  ],
});
```

Here `agent` and `envId` refer to an agent and an environment created earlier. The ceiling is 999 file resources per session, so a batch of 1,500 separately attached files has to be divided over at least two sessions.

*Repositories.* Both fit on one session, since multiple GitHub repositories are allowed.

*Memory.* Findings that must outlast a session belong in a `type: "memory_store"` resource, which provides persistent cross-session memory. A session can carry 8 of them at most.

*Error handling.* Resolution of resources happens at creation time. Put the handling for a bad `file_id` or an unreachable repository around `sessions.create`, because that is where those failures appear.

*Timing.* The call above has no `initial_events`, so on success the session is registered and nothing more. Work has not begun and no sandbox exists yet. The sandbox is provisioned later, when the session first requires one.